`file.media_type` in an Inference hooks file frame (Claude Enterprise only; file checks are in beta) is best effort: Anthropic reads it from the file's bytes where it can, falls back to the caller's claim, and uses `application/octet-stream` if neither yields a type. `file.file_name` is the caller's name or a replacement set by the upload route; long names can be cut, usually with the extension kept, so the characters just before the extension can't be trusted. `file.size_bytes` may be caller-reported, and it is `null` when the size is unknown at send time.